# `relaunchEnforcementHours` in Claude Desktop v1.40609.0

`relaunchEnforcementHours` is an integer setting in Claude Desktop managed configuration. In v1.40609.0 (2026-08-27) it sat under `bootstrap` in JSON and was read from served configuration only, meaning a bootstrap URL. A value placed in a local configuration file or in device management was ignored with a warning.

```json
{
  "bootstrap": {
    "relaunchEnforcementHours": "<integer>"
  }
}
```

Release v1.46388.1 (2026-09-04) moved the nested path to `lifecycle.relaunchEnforcementHours` and also allowed the key to come from device management. That release no longer read the old path, and earlier releases do not read the new one.